A network administrator at a manufacturer is trimming the Windows registry policy for Claude Desktop now that the PCs run on the Enterprise Admin Console's configuration. He needs to know which entries still do anything.

That policy is a managed profile. If it sets any key other than app-behavior keys, including `forceLoginOrgUUID`, a device on the console's configuration still takes these from the profile:

- the network proxy keys, which the console can't set
- `disableWslSessions`
- the keys that keep a device on its managed profile
- `isLocalDevMcpEnabled` set to `false`, for local (stdio) servers in the console's managed MCP servers only

Other settings, such as the inference provider, restrictions and telemetry, come from the console. The same list holds for a macOS configuration profile and for `/etc/claude-desktop/managed-settings.json` on Linux.